An operator who wants a self-hosted Claude Managed Agents server to issue IDs in the hosted service's format, like `sesn_01…`, has to remove the marker that the server inserts after the prefix. Out of the box that marker is `local`, so an ID reads `sesn_local_01…`. Choosing `none` drops it. The choice is made in `server.id_marker` in the YAML settings file, and the matching environment variable is `CMA_SERVER__ID_MARKER`.